**Database MCP server and a remote HTTP one both report "failed" in the Agent SDK. Causes?**

Each has its own likely culprit in the Claude Agent SDK. For the database MCP (Model Context Protocol) server, suspect an invalid connection string. Verify its format, such as `postgresql://user:password@localhost:5432/mydb` for Postgres, and confirm that the database is accessible.

For the remote server, suspect network issues. Servers that use HTTP or SSE transport need a reachable URL, so test that URL and make sure any firewalls allow the connection.

If both of those check out, missing environment variables, such as unset tokens or credentials, are another common reason for a `"failed"` status in the `init` message.